**Q: We're on QuickBooks Payroll rather than Gusto. I've heard that makes us second-class in Anthropic's Small Business plugin. True?**

That is mistaken. The plugin's payroll-prep skill describes QuickBooks Payroll as on "Equal footing with Gusto, not a lesser path." From QuickBooks it tells Claude to pull the employee roster, pay type and rate with its frequency, employment status, PTO (paid time off) policy balances, the pay schedule and frequency, and the last completed run for the prior-period comparison. The QuickBooks run detail carries each employee's gross pay, hours and where those hours came from, so an entry taken from a timesheet can be told apart from one entered manually.